An admin configuring Federated agent access for Claude Tag may open a Slack channel's page to copy its identity-token subject and find nothing to copy. This happens with certain channels, for instance a private one shared across the workspaces of an Enterprise Grid, which have no subject before their first session has taken place. When the page reports that the channel has no subject yet, post a mention of `@Claude` in that channel, then refresh the page and look again for **Subject for federated access** under **Identifiers** on the **Advanced** tab.